Tomás has copied the URL three times and confirmed that the group ID is correct, yet every attempt to read his data team's Claude Code configuration comes back as `404`. He is starting to suspect the group has vanished.

The request headers are the first thing to check. Get RBAC Group Claude Code Managed Settings (`GET /v1/organizations/claude_code/managed_settings/rbac_groups/{rbac_group_id}`) is part of the beta Claude Code Managed Settings API, and every request to it must include this header:

```
anthropic-beta: ce-claude-code-managed-settings-2026-10-06
```

A request without the header returns `404`. The same status comes back when the organization is not enabled for this beta, and the API is available to Claude Enterprise organizations only. If adding the header does not help, Tomás should find out whether his organization is enabled. His credential must be an organization-level Admin API key with the `read:claude_code_managed_settings` scope.